**Our service account gets 403 on `regenerate_signing_secret` for an organization webhook endpoint. How do I tell what it's missing?**

The error names the missing permission. Organization webhooks requests (beta on the Claude API) return a `403` when the account's role doesn't include the permission that the request needs.

For a service account key or personal key scoped to the organization, the account's organization role decides what it can do. Listing or getting endpoints takes `developer` or `admin`. Creating, updating, or deleting an endpoint, or replacing its signing secret, takes `admin`. If your service account has the `developer` role, it can read endpoints but can't call `POST /v1/organizations/webhooks/{webhook_endpoint_id}/regenerate_signing_secret`. Use an account with the `admin` role, or an Admin API key, which can make every endpoint management request.